**What to review before an irreversible, organization-wide setting**

Read the feature eligibility table first, then the list of what falls outside coverage. That review belongs before you enable HIPAA readiness on Claude Models on Google Cloud (Anthropic managed), because the change lasts permanently, an administrator can't switch it off, and it takes in the whole organization. A company that already has the setting in a different Anthropic organization should know that it doesn't carry over to the organization used with Google Cloud.